A backend developer at a food delivery startup is writing a thin HTTP wrapper that registers machine identities, and she must decide which Anthropic-specific headers her function should accept. The Claude API's beta Create Service Account endpoint, `POST /v1/organizations/service_accounts`, lists two, and both are optional: `anthropic-version`, a string, and `anthropic-beta`, an array of AnthropicBeta values. Her wrapper can treat both as optional arguments.

This request sets the version and omits `anthropic-beta`:

```bash
curl https://api.anthropic.com/v1/organizations/service_accounts \
    -H 'Content-Type: application/json' \
    -H 'anthropic-version: 2026-10-21' \
    -H "Authorization: Bearer $TOKEN" \
    -d '{"name": "dispatch-worker"}'
```

Authentication is required regardless. `$TOKEN` must be an OAuth access token with the `org:admin` scope, and an Admin API key is not accepted.